The Translate Listings for Etsy plugin, offered in the Claude marketplace, is made up of one connector and five skills. The connector is Makebox, which connects to `mcp.makebox.ai`. The skills are `choose-languages`, `review-translation`, `translate-buyer-messages`, `translate-listing` and `translate-many-listings`. Between them they cover picking languages, checking an existing translation, handling buyers' messages, and translating either a single Etsy listing or several.